# Briefing: the operation record kept with each quote

**Subject.** The quote-build skill of the Claude for Manufacturing plugin (anthropics/claude-plugins-official) stores an operation record alongside every quote.

**Why it exists.** The skill's hours-ladder reference gives two reasons. Revisions re-derive from the record, and someone will one day ask how good the estimates were.

**What it holds.** For each operation the record keeps:

- the part and the revision priced to
- `op_seq`, work center and machine class
- the rung (the operation's level, 1–4, on the ladder that ranks sources of hours), the path and the cutting data basis
- setup and run as low, expected and high values, with units
- the quantity breaks at which they were priced
- every source cited
- the geometry estimate's `document_ref` and approval state
- the date derived

**How it relates to the internal cost sheet.** The same three-value range appears on the sheet, where Setup h (setup hours) and Run min/pc (run minutes per piece) are each printed as low / expected / high with the source of each bound. The sheet also has an Other rungs column, listing each other rung's setup, run and variance against the basis, and a Variance drivers column, which names what causes a gap and tags any assumed plant values.

**What uses it now.** A price counter is worked out again from the stored record. CAD is never reopened for it.

**What is missing.** According to the hours-ladder reference, the record contains enough to set estimates against actuals when the job closes, matched by part, revision and operation. The reference also states that this comparison has not been built yet.